**Q: So I drop in an RFQ this morning and `rfq-to-quote` hands me a finished quote in the same session, right?**

Usually not. The `rfq-to-quote` skill in Claude for Manufacturing states that its chain "does not run in one sitting," and that building it as though it does is the main way it goes wrong. Steps 1 to 5 run when the RFQ (request for quote) lands, covering intake, the questions back to the customer and a provisional bid/no-bid. The chain then pauses while the customer answers, often for days. The skill notes that this wait is usually the longest single stretch in quote turnaround, and it tells Claude to treat the inquiry as resumable state.